What If the Tactician Built This, a Claude marketplace plugin by Lex from SigmaStudioz, offers a review on request, according to its listing. When the user asks to have the Tactician take a look, it gives what the listing calls a plain-verdict review. The review identifies "the one narrow path that still wins" and names the deliberate sacrifice that the path involves, meaning what is given up on purpose to take it.